**I assumed Claude Code uses zero tokens while I'm away from the keyboard. Is that right?**

Not necessarily. Two Claude Code features, session recap and idle compaction, can use tokens while you're idle, so a session you aren't typing in may still add to your usage. Compaction, in general, means summarizing the conversation history.

Neither one is compulsory. Session recap can be turned off, and so can idle compaction, if you'd prefer that they not spend tokens in the background while you're away.